The end-to-end 4D workflow exercise in Claude Academy's AI Fluency for K-12 Educators course finishes with a conversation between colleagues. After applying Delegation, Description, Discernment, and Diligence to a real task with AI, the educator brings their log, the notes kept during the work, to a colleague and debriefs. The purpose is to share processes, not to compare outputs.